**`content` as a single block or an array in MCP sampling**

`CreateMessageResult.content` and `SamplingMessage.content` each accept either one content block or an array of content blocks under SEP-1577, a Model Context Protocol (MCP) proposal created on 2025-09-30 for `sampling/createMessage`. The change to `result.content` is backwards incompatible, but supporting parallel tool calls requires it. The change to `SamplingMessage.content` makes a tool loop much more natural to write. Authoritative requirements are in the current MCP specification.